Old cron jobs keep turning up at a podcast network. Staff now sign in individually to its show-notes agent, hosted on a self-hosted Claude Managed Agents server, yet forgotten scripts still get through with the original master key. The developer wants that door shut.

`auth.refuse_server_api_key` does this. Set to `true`, it makes the server refuse the server API key on every route. Its default is `false`, and it has no environment variable, so it goes in the YAML settings file.

```yaml
auth:
  refuse_server_api_key: true
  issuers:
    - name: staff
      issuer_url: https://id.example.com
      audiences: [show-notes]
      roles:
        - group: producers
          role: developer
```

Two conditions come with it. The value `true` needs at least one entry in `auth.issuers`, the OpenID Connect issuers whose tokens the server accepts. Also, every admin CLI command that takes the server API key fails from then on, so the forgotten scripts aren't the only thing that stops working.